# File references in the `ant` CLI

The `ant` command-line tool for the Claude API offers three routes for request data. Flags carry scalar fields and short structured values. A stdin document, meaning JSON or YAML on standard input, carries nested or multiline bodies. The third route, the `@file` reference, pulls the contents of a file into a string or binary field. It appears inside the other two: in a structured flag value or in a stdin document.

A PDF sent to the Messages API shows a reference inside a flag. The `data` field of the document block names the file:

```bash
ant messages create --model claude-opus-5-6 --max-tokens 1024 \
  --message '{role: user, content: [{type: document, source: {type: base64, media_type: application/pdf, data: "@./scan.pdf"}}, {type: text, text: "Extract the text from this scanned document."}]}'
```

Encoding is automatic by default. `ant` works out the file type, and binary files are converted to base64. Two prefixes override the detection:

| Prefix | Encoding |
| --- | --- |
| `@file://` | Plain text |
| `@data://` | Base64 |

Expansion in stdin documents affects which documents are safe to run. When a document contains a value like `@./notes.txt`, the CLI opens that file and sends what it holds in the request. The author of the document can point at any file that the user running the command is able to read. A stdin document is therefore appropriate only when its origin deserves the same trust as the user's own command line.